**How often does the MCP Filesystems WG meet? Can I put a permanent recurring block on my calendar?**

The charter of the Model Context Protocol (MCP) Filesystems Working Group lists one meeting, the Working Session. It is biweekly, runs 60 minutes, and is meant for technical discussion and proposal review. Treat any recurring block as tentative, though. The charter marks that cadence as provisional and says it is subject to change once the first working session sets it. Meeting logistics and scheduling are decided autonomously by the group's leads.